**Q: A colleague told me Opus 4.7 was on the Claude Platform on AWS from launch. True? What else was there?**

Your colleague is correct. When the Claude Platform on AWS became generally available on May 11, 2026, it offered three models: Claude Opus 4.7, Sonnet 4.6 and Haiku 4.5. Anthropic also said that new models would ship on the Claude Platform on AWS as they launch, so those three describe the lineup on that date. The model commitment parallels what Anthropic said about features: all new features and betas ship on the Claude Platform on AWS the same day they go live on the native Claude API.